# Choosing an enum schema for an MCP elicitation form

In the Model Context Protocol (MCP), version 2026-07-28, an `elicitation/create` request in form mode asks the user for non-sensitive information through a form in the client. When a field offers a fixed list of choices, four current enum schemas can describe it. Two questions decide which one fits.

**How many values does the user pick?** One value calls for a single-select schema, which has `type: "string"` and an optional `default` that is a string. Several values call for a multi-select schema, which has `type: "array"` and an optional `default` that is an array of strings.

**Does each option need a display title separate from its value?** If so, use a titled schema. If the values can stand on their own, use an untitled one.

| Picks | Display titles | Schema | Required member holding the options |
|---|---|---|---|
| One | No | `UntitledSingleSelectEnumSchema` | `enum`, an array of strings |
| One | Yes | `TitledSingleSelectEnumSchema` | `oneOf`, an array of `{ const, title }` objects |
| Several | No | `UntitledMultiSelectEnumSchema` | `items`, shaped `{ type: "string"; enum: string[] }` |
| Several | Yes | `TitledMultiSelectEnumSchema` | `items`, holding an `anyOf` array of `{ const, title }` objects |

The two titled schemas use different keywords in different places. The single-select form puts `oneOf` at the top level of the field, while the multi-select form nests `anyOf` inside `items`.

All four schemas accept an optional `title`, `description` and `default` for the field as a whole. The two multi-select schemas also accept optional `minItems` and `maxItems`.

A fifth enum shape, `LegacyTitledEnumSchema`, will be removed in a future version, and `TitledSingleSelectEnumSchema` is its replacement.